**No rollback endpoint for plugins?**

*I expected separate rollback and promote routes in the Claude Enterprise Plugins API. Do I have to re-upload the old files?*

No re-upload is needed. Versions are immutable, and moving between them is one operation: set `served_version_id`, the pointer to the version members are served, using

```
POST /v1/organizations/plugins/{plugin_id}
```

Point it at an earlier version to roll back, and at a later one to roll forward. You can find versions with `GET /v1/organizations/plugins/{plugin_id}/versions`.

Choosing a version this way pins the plugin permanently (`served_version_pinned: true`). From then on, new API uploads and Git synchronizations are stored but not served until someone chooses them. This applies to organization-owned plugins; choosing the served version of a member-owned plugin returns `403`.